**Does Anthropic's financial services deployment guide say when to pick one Claude product over another?**

It does. The deployment guide for financial services, which Anthropic introduced on May 5, 2026 in the article "Deploying Claude across financial services," includes a product matrix devoted to that choice. The matrix lays out when to use each of six options: Claude Chat, Cowork, Code, the Microsoft 365 add-ins, the Claude Platform, and Claude Managed Agents. The question comes up in practice because, by Anthropic's account, most financial firms running Claude were using more than one of its products.